**Scoped API key and service activity types**

`scoped_api_key_updated` is a Claude Compliance API activity type meaning that a scoped API key was renamed or had its activation state changed; `scoped_api_key_deleted` means that such a key was deleted. `service_created` is logged when an organization service is explicitly created, and `service_deleted` when one is deleted. `service_key_created` marks a new organization service key, and `service_key_revoked` marks one being revoked. These six values work in `activity_types[]` on `GET /v1/compliance/activities`.

```
GET /v1/compliance/activities?activity_types[]=scoped_api_key_updated
```